The emergency runbook of a school-bus routing vendor says: if our encryption key breaks, point Anthropic's alerts at a fresh backup address. A reviewer doubts the step would work.

The doubt is justified. The step relies on organization webhooks, the beta Admin API under `/v1/organizations/webhooks` on the Claude API. If the default workspace uses a customer-managed encryption key and Anthropic can't use it, the failures reach beyond endpoints that depend on the key (those with any value encrypted by it). List requests fail entirely if even one endpoint depends on the key. Create, update, and replace-secret requests usually fail for all endpoints. The usual error is a `500`.

Registering a backup or redirecting an untouched endpoint therefore usually fails during the outage. The runbook should restore the key first, then list the endpoints and catch up on missed events.